# Questions and answers: plugin sharing controls for Claude organizations

**Does an Owner have to take part when one member shares a plugin with another?**

No. In a Claude Team or Enterprise organization, members share skills and plugins they made with specific people in the organization on their own, as long as **Skill sharing** allows it. The setting is in **Organization settings > Plugins & skills > Policy**.

**Why is there no Skill sharing switch in my settings?**

Your organization settings may list **Policy** as its own page. There the same switch is labeled **Members can share plugins with each other**.

**Sharing is on, yet an Enterprise member with custom roles can't share. What is missing?**

Check the member's capabilities. On Enterprise, a member with custom roles also needs **Share skills and plugins with org members** to share with people. Capabilities are set per role, on the **Capabilities** tab in **Organization settings > Roles**.

**Is Share skills and plugins with groups enough for sharing with user groups?**

Not alone. Such a member needs it together with **Share skills and plugins with org members**. The organization's **Share with groups** and **Skill sharing** switches must also be on.

**How does an Owner cut off what a departed member shared?**

Open the **Inventory** tab of **Plugins & skills**, or the **Plugins** page, in **Organization settings**, and select **Review** in the notice about former members. Pick the person, then either select **Stop sharing** on a single item or stop sharing all of their items at once, and confirm.

**How quickly do recipients lose access?**

Right away. Once the Owner confirms, everyone the item is shared with loses it.